Where does the work physically happen when a Claude Managed Agents (beta) agent writes a script to disk and then runs it? Both actions are tool executions, and tools run inside a workspace that belongs to that session alone. The agent loop lives elsewhere, on Anthropic's orchestration layer. The workspace for bash commands, file operations and code is the container, which Managed Agents provisions on a per-session basis.